Action items and a summary are the outputs of one bot design for the Zoom Meeting SDK for Linux. To reach them, the bot joins a meeting, produces a real-time transcription, and runs AI analysis. It then extracts the action items and finishes with the summary. The Zoom plugin's `meeting-sdk/linux` skill lists this five-step flow among its production architectures under the name AI meeting assistant.